A museum's developer wants Claude to walk through the screens of an exhibit kiosk and report broken buttons. His draft request, copied from older code, gives the desktop-control tool a name, a screen width and height, and a beta header.

The current request shape for computer use on the Claude API needs none of those. It is the computer toolset, a single `tools` entry that gives Claude a group of member tools such as `screenshot`, `left_click` and `type`. The toolset is GA, so no beta header is sent, and the entry has no `name` and no display dimensions:

```json
"tools": [{"type": "computer_toolset_20260801"}]
```

The name, the `display_width_px` and `display_height_px` fields and the beta header in his draft belong to the earlier `computer_20251124` tool. He removes them and sends the one-field entry, using a model and platform that offer the toolset.